**Q: Since Sonnet 5.5 and Haiku 5.5 take user comments beside the tool results, should my app's reminders ride along in that text block?**

No. On Claude Sonnet 5.5 and Claude Haiku 5.5, an agentic loop on the Claude Messages API uses two separate channels. What the user typed goes in a `text` block after the last `tool_result`. Notices from your application, such as reminders, go in a system message following that `user` message. Never put a notice and the user's words in the same block.

```json
[
  {
    "role": "user",
    "content": [
      { "type": "tool_result", "tool_use_id": "toolu_01", "content": "Lint finished: 2 warnings" },
      { "type": "text", "text": "Skip the docs folder for now." }
    ]
  },
  { "role": "system", "content": "The remaining token budget is now 20,000 tokens." }
]
```